Exporting `AWS_ACCESS_KEY_ID`, `AWS_SECRET_ACCESS_KEY`, and `AWS_SESSION_TOKEN` doesn't guarantee that an SDK client for Claude in Amazon Bedrock (`bedrock-mantle`) will use them. Those variables belong to the AWS credential chain, which ranks last. Anything supplied at client construction is used ahead of everything else. If nothing was supplied, a bearer token (Amazon Bedrock API key) in the environment outranks the chain, and the variable that holds it is `AWS_BEARER_TOKEN_BEDROCK`.